Suppose an eval score is already on file for an agent built on Claude Fable 5.2 through the Claude API. It can serve as the reference point for a preserved-thinking migration with no rerun, provided none of the requests behind it got a 400 from the prefix check, which verifies that replayed `thinking` blocks match the conversation that produced them. If such 400s occurred, the number is not a clean baseline. This reused score for the current, unmodified harness is Arm 1 of the three-arm protocol, the A/B/C experiment that validates the migration.